**Q: When people talk about Claude's prompt cache, what's stored in it? Is it saved answers?**

The cache holds preprocessing work on your input, not replies. With prompt caching, Claude keeps the results of tokenizing the prompt, creating embeddings for each token, and adding context from surrounding text, where it would otherwise discard them after responding.

Think of the cache as a lookup table. Each entry maps a specific input message to the computational results for that message. For example, a message starting "Summarize this long text" gets paired with the preprocessing done on it. When an app calling Claude on Amazon Bedrock sends that content again, Claude can check the table and reuse the stored work.